# Should you turn on `alwaysStartWithDefaultModel`?

Administrators of Claude Desktop on third-party (3P) decide whether a user's choice in the model picker carries over to later work. The key that controls this is `alwaysStartWithDefaultModel`.

```json
{
  "alwaysStartWithDefaultModel": true
}
```

**Turn it on if new work should begin from a known model.** With `true`, each new chat, task and Code session opens on the default model at its starting effort level, whatever the user chose last. Users can still switch, but a different model, or a different effort level for the default model, lasts only for that one conversation or session.

**Leave it unset if users should keep their picks.** Claude Desktop then remembers the model or effort level that a user selects and starts new work from it.

**Does turning it on force users to reset effort on other models each time?** In Claude Desktop 19.56994.0 or later, it doesn't. The app remembers the effort level that a user picks for any model other than the default model and applies it the next time the user picks that model.

**Does it need a hand-written model list?** No. The setting works when model discovery fills the picker from the provider's model list instead of an `inferenceModels` list. `defaultModelEffort`, which sets the default model's starting level, works with discovery as well.

**Can you try it and go back?** Yes. Enabling the setting leaves the choices that users saved earlier in place, and those choices take effect again once you turn the setting off.